**Sending the user to log in for an MCP server**

To obtain a user's login and consent, a client holding an accepted client ID launches a browser with a URL that names the target server and carries a PKCE challenge. The target goes in `resource` (RFC 8707), and the challenge, later paired with a verifier, in `code_challenge`. Typical companions are `response_type=code`, `client_id`, `redirect_uri`, `scope`, `code_challenge_method=S256` and `state`. An excerpt of the query:

```http
&resource=https%3A%2F%2Fyour-server.com%2Fmcp
&code_challenge=E9Melhoa2OwvFrEMTJguCHaoeK1t8URWbuGJSstw-cM
&code_challenge_method=S256
```

In the Model Context Protocol (MCP, version 2026-07-28, HTTP transports), the destination is the `authorization_endpoint` from the authorization server's metadata.